**Is it true that there's one repeatable recipe for wiring up any Zoom Video SDK feature on Linux?**

That is what the video-sdk/linux skill of the Zoom plugin claims. The skill, found in Anthropic's knowledge-work-plugins repository, describes a universal 3-step pattern, summarized as Singleton → Delegate → Subscribe. Step one is getting the singleton, meaning the SDK, its helpers, the session or the users. Step two is implementing the delegate, which holds the event callbacks. Step three is subscribing and using the feature. The skill says that once you understand this formula you can implement any feature, and it treats `concepts/sdk-architecture-pattern.md` as its master document.